Halfway through a nightly cleanup, the agent behind a public library's catalog server stops responding. Its last requested command opened a log in `less`, and nothing has come back since.

The agent uses the Claude bash tool, whose session can't run interactive commands. `vim`, `less`, password prompts and anything else that waits for input on stdin all fall under this limitation. A command that never completes blocks the session forever.

The library's application should give every command a deadline. When it passes, the application stops the shell and everything the command started, restarts the session, and reports the failure to Claude with `is_error` set to `true`:

```json
{
  "type": "tool_result",
  "tool_use_id": "toolu_01A09q90qw90lq917835lq9",
  "content": "Error: command did not finish within 30 seconds",
  "is_error": true
}
```

Printing a file with `cat` avoids the pager, and file edits can go through the text editor tool in place of `vim`.